`org:admin` is the scope an access token needs for the Admin API requests that set up External Storage, meaning customer-owned storage for Enterprise Frontier Safeguards (beta). A token without it gets an error. So does a request from an organization that doesn't have access to Enterprise Frontier Safeguards yet, or a request that omits the beta header. Attach and detach report a missing header differently, saying `inference_data_privacy` isn't a valid field. Should that message appear when access and the header are both in place, contact your Anthropic account team.